**Once a subagent is done and sitting idle, does it stop counting toward the thread limit in Claude Managed Agents?**

It keeps counting. A session can have at most 25 child threads at a time, and idle threads hold their place until you archive them. Archiving a thread that has completed its work is optional, but it's how you free the slot. With the Python SDK for this beta feature:

```python
archived = client.beta.sessions.threads.archive(thread.id, session_id=session.id)
```

Leave workflow run threads out of that cleanup. The server archives them itself, you don't need to, and you can't while the run is open. They're also exempt from the 25-thread limit. When you list threads, a run's threads are the ones whose `workflow_run_id` isn't `None`.